**Q: My impression is that custom tools in the Linear × Claude Managed Agents bridge execute on the host side. Have I got that right, and which events are involved?**

You have it right. The Custom tools extension, listed in the CLAUDE.md of `managed-agents/linear` in the anthropics/claude-quickstarts repository, is described as host-side execution. Two Managed Agents events carry it: `agent.custom_tool_use` and `user.custom_tool_result`. Custom tools is one of six optional extensions, alongside a GitHub repo mount, MCP tools, outcomes, multiagent and a memory store, that Claude is told to offer after the base bridge works. For the exact event fields, the file directs Claude to the `/claude-api` skill's `shared/managed-agents-*.md` docs.